# Questions admins ask about turning Claude Tag off

Claude Tag is Claude working in a team's Slack channels. Its settings live in scopes: the Slack page at the root, then workspaces, then channels.

**How do I stop it in one workspace or channel?**
Turn off that scope's enable switch. On the Team plan you usually have only the single Enable Claude Tag in Slack switch, with some exceptions, and it affects the channels of every connected workspace.

**I switched off the parent scope. Why is a channel still active?**
The channel, or its workspace, has its own On setting, which survives an Off above it. Enterprise admins should note that launching setup for a single workspace sets that workspace's switch to on.

**How do I undo a scope's own setting?**
Use the Use inherited setting link beneath the switch. Alternatively, while the switch is on, open Advanced and return the Claude Tag version to Inherit. Until you set a switch yourself, the byline "Inherited: On" or "Inherited: Off" reports the value coming from the scope above.

**Is Disconnect the same as switching off?**
No. Every connected workspace has a Disconnect under Connected workspaces on the Slack page's General tab, and using it starts deletion of that workspace's Claude Tag data right away. Your access bundles, which supply credentials and repositories, remain. Read up on disconnecting a workspace before you click it.

**Can I tune a single channel that is shared across Enterprise Grid workspaces?**
There is no per-channel override for it. Where Claude Tag answers in such a channel, it draws only on the Slack page's settings, and workspace or channel bundles, instructions and memory have no effect on it.